**Some of my MCP tools have no description. What should the custom tool declaration use?**

Fall back to the tool's name. In Claude Managed Agents (beta), each MCP tool you wrap becomes one `custom` tool whose `description` is required and non-empty. MCP's `name`, `description` and `inputSchema` map one to one onto the declaration. In Python:

```python
from typing import Any, cast
from anthropic.types.beta import BetaManagedAgentsCustomToolParams
from mcp import types


def to_custom_tool(tool: types.Tool) -> BetaManagedAgentsCustomToolParams:
    return {
        "type": "custom",
        "name": tool.name,
        "description": tool.description or tool.name,
        "input_schema": cast(Any, tool.inputSchema),
    }
```

The `or tool.name` expression covers the missing description. The `cast` converts nothing: it hands the schema dictionary to the SDK's typed parameter unchanged. This function sets no `permission_policy`, and custom tools default to `always_allow`, so add a policy to each tool.